No spend in the last 30 days means no row in the file, because the chosen period can't reach back further than that and only projects with spend in it are listed. Within that window, classic claude.ai projects and projects in the new projects experience both appear, although the name reads **Private project** for those not open to the whole organization. These rules apply to **Export CSV** on the spend by project or tag page (claude.ai/admin-settings/usage/projects, under **Organization settings**), which supplies IDs for project tags, a beta feature.